# Worked Example: Updating a Forecast with Claude Cowork

An analyst has a forecast model and several PDFs with new figures, all saved on her computer. She wants to use this as her first task in Claude Cowork, which completes tasks over many steps and saves finished work.

**Checking the fit.** A good first task is one that is spread across tools, takes several steps, or needs real work on the computer. Her task meets two of these conditions: it takes multiple steps and it involves local files.

**Setting the working folder.** She opens the Claude desktop app, where Cowork can work in a folder on her computer. She could point Cowork at a broad directory that several tasks share, or at a folder scoped to one piece of work. She picks the folder that holds only the model and the PDFs.

**Describing the result.** Her request states the outcome:

```
Update the forecast model with the figures from these PDFs.
```

**What Cowork does.** With the location set, Cowork reads what is in the folder and identifies the relevant material by itself. It writes the result to that folder as a real file, saving new files alongside the existing ones. She can open the file, share it, or keep editing it.

**Follow-up tasks.** The same pattern of setting a folder and describing a result applies to "Turn the research in this folder into a one-page brief" and to "Write a status summary from last week's Slack and Linear activity."